An engineering manager at a mid-sized software company has to show her director what the team's AI coding assistant has done for delivery. She has usage numbers in one place and sprint tickets in another, and she would like one write-up that joins them.

The GitHub repository anthropics/claude-code-monitoring-guide, titled the Claude Code ROI Measurement Guide (ROI is return on investment), has a file for this job: `report-generation-prompt.md`. It provides a ready-made prompt to use with Claude Code's Linear MCP integration, the connection through which Claude Code works with the team's Linear data, to generate comprehensive productivity reports.

She first makes sure the Linear MCP is configured. She then runs the prompt with `claude -p`, replacing the sample Claude Code metrics inside it with her team's actual telemetry data. The prompt asks Claude to combine those metrics with the last sprint's velocity from Linear.